**Q: Can dependencies be shrunk or removed rather than just tracked? What does roadmap-update suggest?**

The roadmap-update skill in Anthropic's Product Management plugin poses four questions for reducing roadmap dependencies, and each points to a different tactic.

First, see whether you can build a simpler version that avoids the dependency. Second, check whether the work can be parallelized by using an interface contract or a mock. Third, consider sequencing differently so that the dependency moves earlier. Fourth, ask whether your own team can absorb the work, which removes the cross-team coordination.

If a feature waits on a platform team, for instance, you could parallelize with a mock or take that work into your own team.